The Verisk XactRestore plugin gives Claude five tools for the rooms and areas of an estimate in Verisk's XactRestore:

- `SearchEstimateGroupsRoomsAreas`
- `CreateEstimateRoomOrArea`
- `UpdateEstimateRoomOrArea`
- `DuplicateEstimateRoomOrArea`
- `ArchiveEstimateRoomsOrAreas`

As the names show, they search, create, update, duplicate and archive. The plugin is listed in the Claude marketplace and lets restoration and remodeling professionals build estimates by describing the work.